Cloud platform pricing is one of the Messages API modifiers that do not apply to Claude Managed Agents sessions. The reason is availability: partner-operated cloud platforms don't offer Claude Managed Agents, apart from Amazon Bedrock. On Bedrock the sessions are billed by AWS, and Anthropic's listed Managed Agents rates, such as $0.08 USD per session-hour of runtime, are not the rates a customer pays there.